**Setting a Claude project aside without losing it**

Suppose you have finished working in a classic project in Claude and want a tidier project list, but you may refer to the project in the future. Don't delete it, because deletion is permanent and takes the project's chats, files, and instructions with it. The right step is to archive the project: open it, click the three dots ("...") in the upper right corner, and confirm. Any members keep their access while it is archived, and you can unarchive it later.